HTTP status alone cannot tell the documented project tag errors in the Claude API's beta apart, because all seven share status 400. What distinguishes them is `error_code`, which also appears inside a `details` object specific to each error, such as `BetaTagKeyArchivedErrorDetails` with `error_code: "tag_key_archived"`. Besides `tag_key_archived`, the codes are `tag_key_not_list`, `tag_value_archived`, `tag_value_not_on_list`, `too_many_listed_tag_values`, `too_many_unlisted_tag_values` and `unknown_tag_key`. All of them are set out in the beta Project Tag Keys reference.